On the train to a client meeting, Jonas, a real estate agent, asks Claude on his iPhone for a property one-pager. It turns out well, and he wants his assistant to be able to open it before he arrives. He hunts through the app for a way to change who has access and finds none.

The one-pager is a Claude Design design, and designs start private to their creator. In the Claude app for iOS and Android, Jonas can ask for a design, view it full screen in the Artifacts tab and edit it. Changing sharing settings isn't possible in the mobile app; that requires Claude on web or desktop.

From his laptop, he opens the design, clicks "Share," and chooses who can open it and what they can do. People he shares it with can view, comment on or edit it.